While building a tool that reviews architectural drawings, a developer needs to attach material to a session he has already created. Having typed `agents.create` and `sessions.create` all morning, he reaches for the same verb again and gets an error saying that the method isn't there.

What he is attaching is a session resource in Claude Managed Agents (beta), and this resource breaks the naming pattern. Session resources use `add` where agents, environments, sessions and vaults use `create`. In Python and TypeScript, which share method names, the call is `client.beta.sessions.resources.add`. The Go SDK names it `client.Beta.Sessions.Resources.Add`.

The remaining methods on session resources carry the usual names: `retrieve`, `update`, `list` and `delete`. Changing `create` to `add` on that one line resolves the missing-method error.